**Q: JSON to refuse an MCP input request from a Claude Code hook? And is cancel different?**

In Claude Code, the `Elicitation` hook handles an MCP server's mid-task request for user input. To refuse the request, exit with code 0 and print this:

```json
{
  "hookSpecificOutput": {
    "hookEventName": "Elicitation",
    "action": "decline"
  }
}
```

The server receives `decline`. Cancelling is a separate outcome with the same shape: set `"action": "cancel"`, and the server receives `cancel` instead. In both cases Claude Code sends your answer straight to the MCP server and shows no dialog, so choose the value according to which response you want the server to see.